**How would you structure a research, then model, then memo pipeline with Managed Agents outcomes?**

As a chain, one stage after another. An outcome in Claude Managed Agents (beta) is a task plus a rubric, sent as a `user.define_outcome` event, and a session runs only one at a time.

1. Send the research outcome.
2. Wait for its terminal `span.outcome_evaluation_end`, with a `result` of `satisfied`, `max_iterations_reached`, `failed` or `interrupted`.
3. Send the modeling outcome, wait again, then send the memo outcome.

Use the same session for all three, since it retains history across chained outcomes. Don't load the stages into `initial_events` at creation: more than one `user.define_outcome` there rejects the whole create with a 400. A chained outcome also gets a 400 while the session is at `requires_action` or `budget_reached`.